Outputs of up to 300k tokens are possible in batch requests on five Opus models (Claude Opus 4.6, Claude Opus 4.7, Claude Opus 4.8, Claude Opus 5, and Claude Opus 5.5), three Sonnet models (Claude Sonnet 4.6, Claude Sonnet 5, and Claude Sonnet 5.5), and Claude Haiku 5.5. The capability is in beta and is turned on in the Message Batches API by the header `output-300k-2026-03-24`.